**After I rename a plugin with the `renames` map in my Claude Code marketplace, what do people with the old name enabled experience? One user says the rename message keeps coming back.**

Normally the plugin loads under the new name, and `claude plugin list` and its `/plugin` details show a one-time notice like `Renamed to "code-formatter" in the "your-marketplace" marketplace`. Claude Code also swaps the old key for the new one in `enabledPlugins` and `pluginConfigs` across the user, project, and local settings scopes. A repeating notice points to managed settings. A plugin enabled there still loads under its new name, but Claude Code can't rewrite managed settings, so the message returns until an admin updates `enabledPlugins` in them.